Detaching a workspace from your own bucket can fail for reasons related to review settings and policy. Anthropic may turn the Admin API request down if Anthropic Human Review would stay off, which you avoid by sending `"human_review": {"type": "enabled"}` with the storage change. The organization's policy can also stand in the way, when it demands customer-owned storage or demands that Anthropic Human Review be off. In the Enterprise Frontier Safeguards (EFS) beta, change such a policy first, or the call can return `workspace_policy_violation`.